**What a `memver_...` ID identifies**

An ID beginning with `memver_` is the `id` of one entry in a memory store's history, as returned by the Claude API's beta List Memory Versions endpoint. The entry points to its memory through `memory_id` (`mem_...`) and to its store through `memory_store_id` (`memstore_...`), gives its RFC 3339 write time in `created_at`, and names the change in `operation`. It may also carry `path`, `content`, `content_size_bytes`, `content_sha256`, `created_by`, `redacted_at` and `redacted_by`, which are optional. Its `type` field gives the object's name:

```json
{ "type": "memory_version" }
```